Comments, checks, clean-up steps and restore steps deleted by a pull request each stood for a promise. For every changed function or branch, an agent in the claude-quickstarts pull request review crew is told to read those deletions and test whether the replacement code still honors each promise. The testing extends to every except branch and every fallback branch. This instruction appears in the prompt `pr-review-crew/prompts/again.md` in the GitHub repository anthropics/claude-quickstarts.